**Q: My pool heaters sell nothing in February. I gather the inventory planner only spares them from the slow-mover list if I tell it the season myself. True?**

True. In Anthropic's small-business plugin, the inventory-planner skill requires the owner to name the season for an item or category. It is never inferred from a quiet month or from what the item sounds like.

Once the season is named, a zero-sales seasonal item goes on a dated watch list instead. The entry records the item, the owner's season start date, and a decide-by date equal to the season start minus the lead time. A May 15 start with a 35-day lead time gives April 10. Every entry must carry a date. If the decide-by date arrives with still no sales history, Claude is told to ask rather than size an order from a season that has not started.